Halfway through wiring Claude into a veterinary clinic's appointment reminders, a PHP developer realizes that the clinic group has a workspace on Claude Platform on AWS. The draft code uses a Bedrock class and has nowhere obvious to put the workspace ID.

Claude Platform on AWS has its own class in the Anthropic PHP SDK: `Anthropic\Aws\Client`. It is available in beta, and it requires the `aws/aws-sdk-php` package as a soft dependency, so that package has to be installed in the project too.

The workspace can be supplied in two ways. One is the named constructor argument:

```php
$client = new Anthropic\Aws\Client(workspaceId: $workspaceId);
```

The other is setting `ANTHROPIC_AWS_WORKSPACE_ID`, which suits this developer, whose staging and production servers each carry their own settings. The classes under `Anthropic\Bedrock` are for Amazon Bedrock, a separate platform.